**The person who approved our app at a client just left that company. Do we need them to redo the Linked billing link?**

No, the connection survives their departure. In Linked billing, a beta feature of Claude Platform OAuth, linking creates a connection between the customer's Claude organization and the user profile you made for them, which is the record in your organization representing that customer. The owner of that connection is the customer's organization. The individual who approved your app on Claude's approval page doesn't own it, so their leaving doesn't end it and isn't a reason to link again.